A cURL command you come back to after a break may find that the short-lived token from your CLI sign-in has lapsed or nearly lapsed. With `-H "Authorization: Bearer $(ant auth print-credentials --access-token)"` on the Claude API request, renewal happens first, because `ant auth print-credentials` handles it on every run. Should that command warn that renewal wasn't possible, sign in once more with `ant auth login`.